Anyone can see credentials that are exposed in client-side code. Because requests to Claude on Google Cloud's Vertex AI depend on secret credentials that must stay secure, a web or mobile app should never send those requests to Vertex AI itself. The app passes the user's text, such as "What is quantum computing?", to a backend that the developer controls and secures. That backend makes the call to Vertex AI, which is why it is described as an intermediary server between the app and Vertex.